Provisioning a CockroachDB cluster, maintaining it, upgrading it and reviewing its health are four jobs for which Claude Code users can get structured skills. The four are gathered in a domain called operations and lifecycle, next to domains such as security and governance. They arrive with the CockroachDB plugin for Claude Code, available from the Claude plugin marketplace.